**Is `Amount = "25"` a $25 budget on a Managed Agents session?**

I want a $25 budget on a Claude Managed Agents session created from C#. I planned to write 25 as the amount with USD as the currency.

**Answer:** That would be 25 cents. The amount is a string in cents, so $25.00 is written `"2500"`, and `"500"` would be $5. Set it through `Budget` and its `MaxListCost` in the call that creates the session:

```csharp
var session = await client.Beta.Sessions.Create(new()
{
    Agent = agent.ID,
    EnvironmentID = environment.ID,
    Budget = new() { MaxListCost = new() { Amount = "2500", Currency = "USD" } },
});
```

Keep the quotes, since `Amount` takes a string. `agent` and `environment` are objects you created earlier with the Managed Agents beta methods of the Anthropic C# SDK.